`dotnet add reference` is the command that CONTRIBUTING.md in the GitHub repository anthropics/anthropic-sdk-csharp gives for using a local version of the Anthropic SDK for C# in another project. It adds the library as a directory reference:

```sh
$ dotnet add reference /path/to/sdk/src/Anthropic
```

Here `/path/to/sdk` is a placeholder for the location of the local repository, and `src/Anthropic` is the directory inside it that the reference points to.